# The `anthropic_workspace` resource: arguments, attributes and protection

The Anthropic Terraform provider, installed from the source address `anthropics/anthropic`, is in public beta. Its `anthropic_workspace` resource manages one Workspace of an Anthropic organization as code. A single argument is required: `name`, a string holding the Workspace's name. Six others are optional: `data_residency`, `deletion_protection`, `display_color`, `external_key_id`, `tags` and `user_profile_id`.

The provider's reference page gives this example, whose values are samples:

```terraform
resource "anthropic_workspace" "example_workspace" {
  name          = "Workspace Name"
  display_color = "#6C5BB9"
  tags = {
    env  = "prod"
    team = "platform"
  }
}
```

Here `display_color` is a hex color code that represents the Workspace in the Anthropic Console. The `tags` map holds user-defined key-value pairs of strings, with one restriction: no key may begin with `anthropic`.

The example leaves out `deletion_protection`, so the Boolean takes its default of `true`. While it is `true`, Terraform refuses to destroy or replace the workspace, an action that archives it. Removal therefore takes two steps: set `deletion_protection` to `false` and apply that change, and only afterwards destroy or replace the resource.

Four attributes are read-only. `id` is the Workspace's ID. `created_at` is an RFC 3339 datetime string for its creation. `archived_at` uses the same format for the time of archiving and is `null` if the Workspace is not archived. `compartment_id` identifies the Workspace's encryption compartment.

A workspace that already exists is brought under Terraform with the import command, in which `example_workspace` is the resource's name in the configuration:

```shell
terraform import anthropic_workspace.example_workspace '<workspace_id>'
```